# Decision Guide: How Should People Get Access to Your Remote MCP Server in Claude?

A developer whose remote MCP (Model Context Protocol) server will be used in Claude can match the server's situation to a feature with these questions.

**Does the server check one fixed API key or token instead of running OAuth?**
Use request header authentication, whose type name is `static_headers`. Claude sends the credential in a request header on every call. On a custom connector, meaning a server added to Claude by its URL, the person adding it enters the credential once. Request header authentication is available on the Free, Pro, Max, Ultra, Team, and Enterprise plans.

**Do some tools work without the user's account while others need it?**
Choose lazy authentication. People can use the account-free tools right away, and the request to sign in appears only when Claude reaches a tool that needs their account.

**Does a customer organization want its users connected without a consent screen?**
Support Enterprise Managed Auth. It provides auto-connect: the server's side accepts an identity assertion in place of the interactive consent step. The assertion comes from the customer's identity provider or from Claude.

**Should each user simply sign in with their own account when connecting?**
That case is OAuth 2.0.

| Need | Feature |
| - | - |
| Fixed key or token, no OAuth | Request headers (`static_headers`) |
| Sign-in deferred until a tool needs the account | Lazy authentication |
| Organization users connected with no consent step | Enterprise Managed Auth |
| Per-user sign-in at connection | OAuth 2.0 |